Good enough, decides the developer of a Ruby gardening-advice bot: if the substitute model has taken over a chat, let that chat stay there and get its small, quick requests back. The bot requests `claude-opus-5-6` with server-side `fallbacks` on the Claude API, and nothing switches over by itself.

The SDK thread helper for message threads (beta) never moves a conversation to a fallback model. It keeps the `model` and `fallbacks` that were set, so the move is manual. Read the `model` in the response's `fallback_message` entry in `usage.iterations`. Then start a new thread from `thread.params` with `model` set to that value and `fallbacks` left out, keeping the `server-side-fallback-2026-07-01` beta header on the request.

The API stores this thread at once, and it stays on the fallback model. Use parameters that this model accepts, because the API might reject values copied from the first request.